Before trusting an old eval score as the reference point for a preserved-thinking migration, look at the errors from the runs that produced it. Take a Claude API harness on Claude Mythos 5.1 that truncates history, where some eval requests were rejected with a 400 by the check that matches replayed reasoning to its original conversation. The resulting number still exists, but it cannot be treated as an untainted starting point. The three-arm validation protocol considers its reused Arm 1 score a clean baseline only when no such 400s occurred.